A repository attached to a Claude Managed Agents deployment is mounted in the container at `/workspace/<repo-name>` by default. Anyone checking that location through Terraform reads `mount_path`, which sits beside `url` (the repository's GitHub URL) and `checkout`. All three attributes are read-only, and together they make up a `resources.github_repository` entry in the `anthropic_beta_deployment` data source, part of the Anthropic Terraform provider.